A veteran programmer hears a colleague claim that code editors will soon go unused and dismisses it. Decades of habit, he reasons, do not vanish in a season. Has any skeptic of similar experience been proved wrong?

Spotify's Niklas Gustavsson told such a story about himself in his Office Hours interview with Boris Cherny, Creator of Claude Code. He recalled Cherny saying, around the September before the interview, something like, "I don't think at the end of the year anyone is going to be using an IDE," meaning an integrated development environment. Gustavsson privately thought that was crazy, though he could imagine it on maybe a two year timeframe. Two months later he found himself not using an IDE anymore. He called it a change he had not seen in 30 years of doing this work.